**Decision guide: main conversation, subagent, or agent team in Claude Code**

Claude Code can spread work across several agents. A subagent works in its own context and reports back to the main conversation. An agent team runs multiple Claude Code instances, called teammates. Both add requests: every subagent, every agent spawned by a dynamic workflow, and every teammate sends its own requests beyond those of the main conversation. The attribution breakdown reports the share that subagents account for.

**Choose a subagent when the work is noisy.** Test runs, documentation fetches, and log processing produce large outputs. Handed to a subagent, that output stays in the subagent's context and the main conversation receives only a summary. The subagent's requests still count against your usage, so pick a smaller model for it or run all subagents on one model. For simple tasks, the subagent configuration can specify:

```text
model: haiku
```

**Choose an agent team only with the cost in view.** When teammates run in plan mode, teams use approximately 7x more tokens than standard sessions, since each teammate is a separate Claude instance holding its own context window. Small, self-contained tasks keep per-teammate usage down.

**Choose plan mode in the main conversation when the risk is a wrong approach.** In plan mode, Claude explores the codebase and proposes a direction for approval before implementing. For a complex task, this prevents costly re-work if the first idea was mistaken. It is the same mode as in the 7x figure, but that figure describes teammates each running in it as separate instances.